**scVI/scANVI troubleshooting: divergence and NaN loss**

The troubleshooting table for scVI and scANVI, two models for integrating single-cell RNA-seq datasets, appears in the scvi-tools skill of Anthropic's bio-research plugin. It says training diverges when the learning rate is too high, and its solution is to reduce the learning rate and increase `batch_size`. For a NaN (not a number) loss, it gives bad data as the cause and advises checking for all-zero cells or genes.